A VP of Sales can follow "buying signals" and "pipeline" even though both are industry-specific terms, and that is the note given for their use in a sample first-contact email. The same sample stresses outcomes and impact over feature descriptions (low technical depth), stays professional yet conversational (medium formality), and relies on urgency, short sentences and active wording (high energy). These settings annotate the fictional cold outreach email in before-after-examples.md, part of Tribe AI's Brand Voice plugin for Claude Cowork.